**Addresses denied to Monitor WebSocket watches**

Monitor WebSocket watches in Claude Code are denied when the URL points at a private, link-local, or cloud-metadata address. The denial includes hostnames that your machine resolves to such an address. A proxy weakens this check: Claude Code doesn't check the address the proxy finds, so a watch behind a proxy can reach a private, link-local, or cloud-metadata address unless the proxy blocks it.